The platform team at a real estate listings company already runs its internal tooling under a service account in its Claude organization. Now they want a small tool that reads organization data, and they wonder whether they must create yet another kind of secret.

They may not need one. The Admin API, Claude Platform's programmatic way to manage members, workspaces, invites, and API keys, accepts a personal key or a service account key, provided the key is scoped to the organization. The tool sends it in the `x-api-key` header or the `authorization: Bearer` header.

Such a key has the permissions of its linked account, so what the tool can do depends on that person or service account. Some calls remain out of reach with a key. The service-account, federation-issuer, and federation-rule endpoints take only an access token with the `org:admin` scope, as do, by default, sensitive Claude Console actions such as inviting a member.